# From First Deliverable to Skill: Stages of Claude Cowork Adoption

Anthropic's guide "Deploying Claude across your organization" describes early Claude Cowork adoption as a progression through levels.

**Stage one: a real deliverable (Level 1).** A team picks one piece of work for Claude to produce against its actual files and systems. The guide suggests entry points by function, including these three:

- Product teams draft PRDs from customer feedback and analytics, and they track time to first reviewable draft.
- HR teams draft performance reviews from a rubric and manager notes, and they track cycle completion rate and manager time per review.
- Marketing teams go from campaign brief to asset draft against brand guidelines, and they track concept-to-review time and rounds of revision.

**Stage two: repetition by hand.** The guide selected its entry points because they convert quickly into Level 2 skills, on the condition that the team has first run them a few times by hand.

**Stage three: a skill (Level 2).** The proven workflow is encoded so that it can be repeated.

Jamf is the guide's illustration of the last step. Its performance reviews ran on a spreadsheet with seven competency facets and logic that branches by level and role. The HR team had worked through that process manually often enough to know what "good" looked like. Jamf then encoded it as a Claude Cowork skill, which guides the manager interactively by asking the right questions, applying the rubric that fits the role and producing the review. The encoding took 45 minutes, which the guide explains by the fact that the workflow was already proven. The skill's contribution was to make it repeatable.